**Q: `ldd --version` says GLIBC, but the Claude Code installer gave me the musl build. Fix? Can I grab the right binary by hand?**

You have two routes when a glibc Linux system ends up with the musl binary. The first is to remove the Claude Code installation and reinstall it. The second is a manual download: the release manifest lets you fetch the correct binary yourself, with `{VERSION}` standing for the release you want.

```text
https://downloads.claude.ai/claude-code-releases/{VERSION}/manifest.json
```

Also report the mismatch as a GitHub issue at https://github.com/anthropics/claude-code/issues. Include the output of both of these commands in the report:

```bash
ldd --version
ls /lib/libc.musl*
```